`/claude-api hillclimb` stops immediately if the developer has no eval script for the Claude-powered app in question. The flow, which repeatedly runs an eval, reads the failures and changes the codebase, treats working without an eval as "just editing and hoping." It sends the developer to `/claude-api build-eval` to create one. Two things must be in hand before returning to hill-climb: a script that runs the eval, and a baseline number, meaning the score of the app before any changes are made.